**I thought Claude apps gateway kept a copy of usage telemetry in its database. Where do I query it?**

There is no copy to query. Claude apps gateway doesn't buffer, aggregate, or store the telemetry it relays. It forwards the OpenTelemetry (OTLP) traffic from Claude Code clients verbatim to the destinations listed in `telemetry.forward_to`, and where the data lands depends entirely on your collector's exporter configuration.

On AWS, for example, you can point `telemetry.forward_to` at the AWS Distro for OpenTelemetry (ADOT) collector and export from there to Amazon CloudWatch, Amazon Managed Service for Prometheus, or any OTLP backend. Query the data in whichever backend the collector exports to.